**Setting a structured output schema for an agent**

If a program built on the Claude Agent SDK needs structured output from its agent, the schema for that output is set through the session's options. The feature is called structured outputs, and one option configures it. A Python developer looks for `output_format` on `ClaudeAgentOptions`, while a TypeScript developer sets `outputFormat` in the `Options` object handed to `query()`.